**Where `settings` is required**

`settings` (`Settings` in C# and Go) carries the values to write in the Claude Tag API, a beta for Claude Enterprise organizations only.

| Operation | `settings` object |
| --- | --- |
| Update Slack Channel | Required |
| Update Slack Workspace | Required |
| Set Up Slack Channel | Optional |

Within the object, each of the six settings is optional. A response always holds all six.